An IT administrator, Bertrand, keeps a log of tool activity through a hook pushed out in managed settings. He sees that refused calls have vanished from his log and asks whether something broke.

Nothing broke; Claude Code 2.1.328 changed the rule. Managed `PostToolUse` hooks no longer fire for a call that was refused before it ran. For such a call the hook cannot write a log entry, rewrite anything, block or stop.

Bertrand has a partial alternative. `PostToolBatch` still receives most of these refused calls, but it does not flag them as refused, so his log built on it would not distinguish them from calls that ran, and it may miss some of them.